A support lead at a small online shop keeps getting asked why certain orders look wrong. The shop runs on Ruby on Rails 8.2, and she wants to check what is actually stored in its database, but she is nervous about changing a record by accident.

Rails Query fits her case. It is a plugin in the Claude marketplace, made by Lewis Buckley, and it queries a Rails app's database in read-only fashion, so it is meant for looking at data rather than altering it. The plugin does this through the `rails query` command.

One condition applies before she installs it: Rails Query targets Ruby on Rails 8.2+ apps. Her shop is on 8.2, so it meets that requirement.